**The knowledge-wiki quickstart's recorded run**

The knowledge-wiki quickstart (`managed-agents/knowledge-wiki` in the GitHub repository anthropics/claude-quickstarts) reads a set of documents once into a markdown wiki kept in a Claude Managed Agents memory store. Its notebook ships with the output of one recorded run on `core`, the default document tier, which holds 8 SEC filings totalling 2.8 MB of text. According to the quickstart's README, that run took 23 minutes and cost about $16 at list price. The README cautions that a user's own run will vary with model, corpus and current pricing.